**Can I point `SELF_HOSTED_RUNNER_ENVIRONMENT_SECRET` at my secret file? Our old scripts use `--pool-secret-file`, too.**

No, that variable carries the secret value itself, not a path. For a file, give the Claude Code self-hosted runner (public beta, Team and Enterprise plans) `--environment-secret-file <path>`. This setting is required. The file holds the environment secret or, for runners spawned by the autoscaling orchestrator, the single-use work-order JWT.

Your old scripts keep working: `--pool-secret-file` and `SELF_HOSTED_RUNNER_POOL_SECRET` are still accepted and print a deprecation notice to stderr. Check versions before renaming, because preview-program runner builds older than 2.1.216 recognize only those older names.